An archived memory store in Claude Managed Agents (beta) loses two abilities and keeps three. A memory store is workspace-scoped memory that persists across sessions, and ArchiveMemoryStore (`POST /v1/memory_stores/{memory_store_id}/archive`) puts it in the archived state. From then on it cannot be written to, and it cannot be attached to new sessions. Reads, deletes and redaction through the API still work. There is no unarchive.